Inès's game studio hosts its code on GitLab. She wants merge requests to be easy to spot in her coding session, and she wonders whether the app-install command a friend recommended applies to her repository.

Claude Code 2.1.259 added recognition of these commands:

```
glab mr create/merge/close/reopen/note/update
```

GitLab merge requests handled with them show as `MR !N` in the collapsed tool summary, and they refresh the MR badge in the footer.

Her friend's command, `/install-github-app`, is GitHub-only. The same release improved it so that, when run inside a GitLab repository, it explains this and points to the GitLab CI/CD docs. Running it in the studio's repository gives Inès that explanation and pointer.